Developers whose Linux app built on the Zoom Video SDK won't join a session, gets no audio or video, fails to build, crashes on memory, or stops at init error 7 can find those problems collected in one document. That document also explains GLib main loop and threading requirements and decodes error numbers. It is titled "Common Issues and Solutions" and belongs to the partner-built Zoom plugin for Claude, kept in the anthropics/knowledge-work-plugins repository on GitHub under the plugin path `skills/video-sdk/linux/troubleshooting/common-issues.md`.